**Q: Am I right that tfcompat never touches the network, even though it runs two copies of Anthropic's Terraform provider?**

Yes. `tfcompat`, the breaking-change check in anthropics/terraform-provider-anthropic, hosts the provider built from checkout OLD and the one built from checkout NEW offline. Each provider runs behind a relay, and the relay answers `ConfigureProvider` itself, so nothing reaches the network. Terraform then validates and plans the generated workspaces under each provider, and nothing is applied. Anything that calls the API is outside what the tool can detect, which covers `Configure`, read, create, update, delete, and import.